# Troubleshooting: an `owner/repo#123` reference in Claude Code isn't clickable

**Symptom:** During a Claude Code interactive session, Claude mentions an issue in the full `owner/repo#123` form, and the text appears plain when you expected a link that opens the issue.

Check these causes in turn.

**Claude Code didn't detect hyperlink support in your terminal.** Issue links depend on terminal hyperlinks. When detection comes up empty, you can decide the matter yourself with `FORCE_HYPERLINK`. A value of `1` switches the issue links on:

```
FORCE_HYPERLINK=1
```

A value of `0` keeps references as plain text, so also confirm that `FORCE_HYPERLINK=0` isn't already set.

**The reference is formatted as code.** Anything inside a code span or a code block is left unlinked, even a correctly formed `owner/repo#123`. If the mention sits in inline code or in a fenced block, plain text is the expected result.

**The reply is very long.** Once a reply runs past about 1,000 lines or 100,000 characters, Claude Code links none of the issue references in it. The limit applies to the reply's length, so a well-formed reference in ordinary prose is affected too.

**Your repository's host gets no issue links.** Claude Code looks at the repository it identifies from your git remote. If that remote is on bitbucket.org, codeberg.org, or gitea.com, no link is created and the reference remains plain text. This is how Claude Code treats those three hosts, and it does not point to a fault in your terminal.